**What happens under the hood when Claude's cache diagnostics compares two requests?**

The mechanism rests on fingerprints, which are lightweight records of a request made of hashes and token-count estimates. It runs in four steps:

1. A request that includes the `diagnostics` object causes the Claude API to store a fingerprint, keyed by the `id` of the response.
2. Your next request supplies that `id` as `diagnostics.previous_message_id`.
3. The API rebuilds the fingerprint for this new request and compares it with the stored one.
4. The response comes back with a `diagnostics` object attached that describes the first point of divergence.

The response `id` is what links the two calls, so your code needs to keep it between turns.